**The `id` of `$.ui.place`**

The `id` field of `$.ui.place` names a row, which is a line a Claude Code mod adds to the terminal transcript (Claude Code v2.1.314 or later). The mod's author invents the name. Its length can run from 1 to 64 characters, drawn from letters, digits, `_` and `-`. Every row the mod has in the transcript needs an `id` of its own.

```javascript
await $.ui.place({ id: 'build-status' })
```